Ten minutes, or 600 seconds, separate the issuing of a Claude Tag identity token from its expiry under Federated agent access. The expiry sits in the `exp` claim and is counted from the issue time, a Unix-epoch value in seconds held in `iat`. A timestamp 15 seconds earlier than issuance, which libraries check on their own, is stored in `nbf`, though that offset is current behavior and may change. Each token is also distinguished by a unique ID, found in `jti`.